An estimate of what it costs to re-send a conversation to a new model is available to TypeScript Agent SDK hooks before the switch happens. The estimate spans `context_tokens`, `prompt_cache_warm` (true or false), `cache_ttl` (`"5m"` or `"1h"`), `estimated_cache_write_usd` and `pricing` (`"configured"`, `"catalog"` or `"default"`). All five are fields of `PreModelSwitchHookInput`, the input of the `PreModelSwitch` event.

```typescript
function logSwitchCost(input: HookInput) {
  if (input.hook_event_name !== "PreModelSwitch") return;
  console.log(input.context_tokens, input.prompt_cache_warm, input.cache_ttl);
  console.log(input.estimated_cache_write_usd, input.pricing);
}
```